Asked what one translated menu costs today, the developer of a restaurant-translation tool starts scripting five hundred fresh Claude API calls to measure it. That may be money spent needlessly. The `/claude-api cost-optimize` workflow defines the baseline cost per task as whatever honest number is cheapest to obtain, tried in a fixed order. History comes first and is free: the usage and cost reports, or the `usage` objects the application has already logged. A baseline run comes second and is paid: running the project's eval or, without one, replaying a representative sample of real requests. If the tool has logged its `usage` objects, the developer rolls those up per menu and skips the paid run.